Section 6 of the aia-generation skill's default template (ai-governance-legal plugin, anthropics/claude-for-legal) asks whether a fundamental-rights impact assessment (FRIA) is required, such as under EU AI Act Art. 27 or a regime equivalent. If one is, it is a separate deliverable that the AI impact assessment does not subsume. When the company's `AI role` is `Both`, meaning provider and deployer, this table is also required:

```markdown
| Obligation | As provider | As deployer |
|---|---|---|
| [specific obligation + pinpoint cite] | [what applies / does not apply] | [what applies / does not apply] |
```